A freelance bookkeeper on a paid Claude plan was tired of clicking "approve" every time her AI helper moved through a website for her, and she wondered whether she could simply hand over a task and let it run. On August 26, 2026, Anthropic announced that Claude in Chrome, its tool for letting Claude work inside the browser, was generally available on every paid Claude plan. The same announcement said Claude could now take browser actions autonomously rather than needing her approval for each one. The check moved to a safety classifier, which validates each action before it is performed to ensure that the action is safe and matches what the user asked for. Her paid plan therefore includes the product, and the per-step prompts are no longer required.